Priya runs a two-person startup whose scheduling tool works with her own company's Zoom account. Now several other companies want to install it, and she doesn't know how to serve many customers at once or get the app listed publicly.

The Marketplace Publishing & ISV Guide addresses this. It belongs to the partner-built Zoom plugin for Claude in the anthropics/knowledge-work-plugins GitHub repository, filed among the general skill's use cases. It covers building multi-tenant applications (one app serving many customer accounts) for the Zoom App Marketplace, handling those multiple accounts, and the app review process.

The guide names three skills that the work needs. The **general** skill handles app configuration, **zoom-rest-api** covers multi-tenant API calls, and **webhooks** covers per-customer event handling. Priya's project touches all three: setting up the app, calling Zoom for each customer, and reacting to each customer's events.